A graduate student is trying out an agent that finds past fraud cases similar to a new one. He would like to get the basic search working first and add a second scoring pass over the results later.

The Claude Cookbook's MongoDB Atlas fraud-review agent, built on Claude Managed Agents, allows that, because reranking is optional. Reranking reorders the candidates from the hybrid vector and full-text search by a relevance score. The host-side Python code builds the function only when two conditions are both true:

```python
reranker = (
    (lambda q, ds, top_k: rerank(q, ds, client=ai_client, top_k=top_k))
    if (ENABLE_RERANK and ai_client)
    else None
)
```

`ENABLE_RERANK` must be set, and `ai_client`, the client passed to the cookbook's `rerank` helper, must exist. Otherwise `reranker` is `None`. In that case the `hybrid_search_similar_frauds` tool still works and returns the first `k` candidates from the hybrid search.